**A test session that leaves no trace**

Fatima runs a trial Claude Code session to confirm that traffic flows through her new self-hosted Agent Proxy. The session succeeds, but the proxy's log shows nothing for it. Her runners launch `claude` through a home-made wrapper script.

An empty log can mean that sessions are connecting directly. That can happen when a `claude` doesn't support the Agent Proxy, or when a wrapper doesn't pass the runner's environment through. Fatima should check the runner's Claude Code version, along with any `claude` started by a wrapper script or lifecycle hook.

The fix has three parts:

1. Update each `claude`.
2. Make every wrapper pass the runner's environment through.
3. Apply the runner egress rule.

A repeat test can then be checked for `agent_proxy_forward_complete` lines in the proxy's log.